Four layers make up an Android app that embeds Zoom meetings under one published design: app UI, meeting orchestration, an SDK facade, and a backend service that does the signing. This division comes from the Android architecture guide for the Zoom Meeting SDK. That guide belongs to the partner-built Zoom plugin for Claude, which is found in the GitHub repository anthropics/knowledge-work-plugins.